**If I attach three memory stores to a Claude Managed Agents session, one of them read-only, how is the agent supposed to tell them apart?**

The platform describes them to the agent for you. Memory stores (public beta) are persistent collections of text files, each appearing at `/mnt/memory/<store-name>/`, and the system prompt automatically receives a short description of every mount. Each description covers four things: the store's name, its path, any `instructions` you supplied on the resource, and its access level.

In your setup the agent therefore sees all three locations and knows which one is `"read_only"`, without your prompt mentioning any of them. To explain what a given store is for in this session, fill in its `instructions` field, which holds up to 4,096 characters.